**Angular app, Zoom Video SDK UI Toolkit. Where does the CSS go?**

It goes in `angular.json`. For an Angular project, the stylesheet of the Zoom Video SDK UI Toolkit (Zoom's pre-built video chat components) is added as an entry in the `"styles"` array:

```json
"styles": [
  "node_modules/@zoom/videosdk-ui-toolkit/dist/videosdk-zoom-ui-toolkit.css"
]
```

That path is the one given by the UI Toolkit reference in the partner-built Zoom plugin, which lives in Anthropic's knowledge-work-plugins repository. The entry points at the file `videosdk-zoom-ui-toolkit.css` inside `node_modules/@zoom/videosdk-ui-toolkit/dist/`.